Ambiguous or novel contract terms, and terms that fit a playbook's fallback range only if the argument is stretched, still go to an approver, with an explicit note about the uncertainty. Terms plainly beyond the fallbacks or on the automatic-escalation list go up as well. Only a term clearly within the fallback range stays with the reviewer. This three-way sort is the calibration rule of escalation-flagger, a skill in the commercial-legal plugin of Anthropic's claude-for-legal repository.